**Shortening the time the server spends on a request**

Sixty minutes is both the default and the longest time that the server works on a request to Claude's beta Messages API. A developer can lower the ceiling to any whole number of minutes down to 15. The figure is a cap rather than an exact cutoff, so it should not be treated as precise. The parameter that holds it is `server_timeout_minutes`.

```json
"server_timeout_minutes": 15
```